**sec-default's `env.get`, `env.set` and `ui.log` rows for organization plugins**

In Claude Code, the `sec-default` mod handles each engine event by a row in its table. For an organization's own plugin, the `env.get`, `env.set` and `ui.log` rows cover environment reads, environment writes and log lines. All three continue past the user tier's hooks, the user tier being where the plugins a person installs sit. When the organization's plugin calls `$.env.get`, it is answered past those hooks, with the environment as written.